# How Claude Code Resolves a Plugin Dependency Against Git Tags

A plugin dependency in Claude Code is another plugin that your plugin relies on. An author lists it in the `dependencies` array of `.claude-plugin/plugin.json` and can attach a version constraint, which is a semantic-version range:

```json
{ "name": "secrets-vault", "version": "~2.1.0" }
```

For git-backed dependencies, the constraint resolves against release tags named `<plugin-name>--v<version>`. Claude Code looks at the repository that hosts `secrets-vault` and picks the highest `secrets-vault--v` tag that satisfies `~2.1.0`. There is one qualification: when that release doesn't support the Claude Code version a user runs, the user can get an earlier release that still falls within `~2.1.0`.

After a dependency has been resolved from a tag, the tag supplies the version number for constraint checks. The `version` field in `plugin.json` isn't used for them, even when the manifest at the tagged commit lags behind the tag.

## When no tag matches

The outcome depends on where the dependency lives.

A plugin with its own repository makes the install fail. The message contains text such as:

```
Dependency "secrets-vault@your-marketplace" has no git tag satisfying
```

A plugin that the marketplace references by a relative path, such as `./plugins/secrets-vault`, is treated differently. The install takes the marketplace's current copy, and the constraint is checked when the plugin loads. Should that copy fall outside the range, the dependent plugin stays disabled, and `claude plugin list` reports the mismatch:

```
Requires "secrets-vault@your-marketplace" ~2.1.0, installed 3.0.0
```

A missing tag therefore surfaces at install time for a plugin with its own repository. For a relative-path plugin it surfaces at load time, and only if the current copy is out of range.